**`CLAUDE_CODE_MAX_CONCURRENT_SUBAGENTS` (Claude Code environment variable)**

`CLAUDE_CODE_MAX_CONCURRENT_SUBAGENTS` sets how many subagents can be running in one Claude Code session before the Agent tool, which spawns them, refuses to start another. On your machine the default is 64, or 32 with 4 GB of memory or less. Before v2.1.349 the default could be as low as 20. The variable accepts a positive whole number written in plain digits and ignores anything else. It requires Claude Code v2.1.217 or later.

```bash
export CLAUDE_CODE_MAX_CONCURRENT_SUBAGENTS="16"
claude
```